**Q: I assumed the Windsor.ai for CRM & Pipeline plugin was read-only reporting. It can't change anything in my CRM, can it?**

It can. The plugin's `crm-manage` skill makes confirmed changes in HubSpot, Salesforce, Pipedrive and GoHighLevel through Windsor.ai. The actions it lists include creating and updating HubSpot contacts and deals, creating companies, tasks and notes, and upserting contacts (updating a contact that exists or creating one that doesn't). That list of four CRMs is shorter than the six covered by the reporting skill `crm-insights`: Zoho CRM and ActiveCampaign are named for `crm-insights` but not for `crm-manage`.